**I'm about to write an integration against the Compliance API's user preferences endpoint. Can I count on getting every member's saved instructions?**

No. On January 5, 2027, the Compliance API's user preferences endpoint began withholding some members' saved instructions. The endpoint was in beta at the time of that change.

Write the integration so that it doesn't assume saved instructions come back for each member. The withholding applied to some members only, so results can be mixed within one organization. Missing instructions for a member don't prove that the member never saved any, because the endpoint may be withholding them.